`/CN=mcp-tunnel-ca` is the subject of the self-signed CA created when an MCP tunnel (Claude Platform research preview) is provisioned without programmatic access. The CA uses an RSA 2048 key and lasts 3650 days. Its three `-addext` flags state the extensions explicitly, so it satisfies the tunnel's certificate requirements no matter what the distribution's `openssl.cnf` sets by default.

```bash
openssl req -x509 -newkey rsa:2048 -nodes \
  -keyout data/ca.key -out data/ca.crt \
  -days 3650 -subj "/CN=mcp-tunnel-ca" \
  -addext "basicConstraints=critical,CA:TRUE" \
  -addext "keyUsage=critical,keyCertSign,cRLSign" \
  -addext "subjectKeyIdentifier=hash"
```